# What the Zoom Cobrowse SDK Provides

Co-browsing, short for collaborative browsing, lets a support agent watch what a customer is doing in a web browser while it happens. The Zoom Cobrowse SDK is a library for adding this to a website. Its features are described in the zoom-cobrowse-sdk skill, which belongs to the partner-built Zoom plugin in Anthropic's knowledge-work-plugins GitHub repository.

The SDK is written in pure JavaScript. It works without plugins or browser extensions, and the agent sees the customer's browser activity live.

A session is established with a PIN. The SDK uses a secure code of 6 digits to make the connection between the customer and the agent.

Once the two sides are connected, three features shape what the agent can see and do:

- **Annotation tools** are for marking up the shared page. The set includes drawing, highlighting, a vanishing pen, a rectangle and a color picker.
- **Privacy masking** keeps sensitive form fields hidden from agents. The fields to mask are identified by CSS selectors.
- **Remote Assist** allows the agent to scroll the customer's page. This feature depends on the customer's consent.

The three features do different jobs. Annotation adds marks to the view, masking removes sensitive fields from what the agent sees, and Remote Assist gives the agent the ability to move through the page by scrolling once the customer has agreed.